**Slash commands and skills, merged**

Slash commands and skills were merged in Claude Code 2.1.3, which was released on January 9, 2026. The stated aim was to simplify the mental model, so that users no longer had two separate concepts to keep in mind. The merge came with no change in behavior for either slash commands or skills.